**Could the browser open something different from what my policy approved?**

Yes, if the two interpret a schemeless URL differently. With the beta browser toolset in the Python and TypeScript SDKs, a supported model such as `claude-opus-5-6` can write a bare host like `example.com`. Anthropic's example URL policy (not production grade) prepends `https://` before reading the host, but that rewrite stays inside the policy. Your driver's `navigate` method still gets the URL as Claude wrote it.

Apply the same test in both places, so the browser opens the URL the policy checked. In Python:

```python
import re

SCHEME_PREFIX = re.compile(r"[a-z][a-z0-9+.-]*:", re.IGNORECASE)

def add_scheme(url: str) -> str:
    return url if SCHEME_PREFIX.match(url) else f"https://{url}"
```

In `navigate`, remember that `input.url` can also be `"back"`, `"forward"`, or `"reload"`, which aren't addresses.